**Verified does not mean trustworthy**

A skill served over MCP can pass every integrity check and still contain instructions that a host should not trust. The check answers a narrow question: are these the bytes the server listed in its manifest? Since the server supplies both the files and the manifest, agreement between them says nothing about the merits of the content. This is the stated limit of digests in the MCP Skills extension.